**Q: We don't have Workload Identity Federation set up and I'd rather not do it this week. A colleague says MCP tunnels on Claude Platform won't work without it. True?**

Your colleague is mistaken. Programmatic access through Workload Identity Federation is recommended, but skipping it is fully supported for MCP tunnels (research preview).

In the manual flow, you create the tunnel in the Claude Console and leave **Set up programmatic access** off. Afterward you get the tunnel token from the tunnel's detail page, generate a CA certificate and register it on the tunnel yourself. Finally, you supply the token and your server certificate as secrets to the tunnel stack, the software that runs inside your network. The Helm and Docker Compose deploy guides each have a **Without programmatic access** tab for this path.